Which beta flag a Claude C# SDK request needs depends on the edit type that it contains. Compaction with `BetaCompact20260112Edit` pairs with `compact-2026-01-12`. Context editing with `BetaClearToolUses20250919Edit` is a separate beta feature, and the compaction flag does not apply to it. For that edit, sent through `client.Beta.Messages.*`, the correct setting is `Betas = ["context-management-2025-06-27"]`.